The Instructions level, numbered Level 2 in Agent Skills on Claude Platform, is the main body of a Skill's `SKILL.md` file. It holds procedural knowledge: workflows, best practices and guidance. Its token cost is under 5k tokens. Claude does not load it at startup. The body enters the context window only when the Skill is triggered, which happens when a user requests something that matches the Skill's description.